Pet owners book appointments through a veterinary clinic's assistant, which reaches the clinic calendar through an MCP server that requires an OAuth login. The developer, who prototypes in Python and ships in PHP, can't tell where the login is supposed to be supplied.

Claude Managed Agents (beta) uses a vault for this: a store of OAuth credentials that a session references. When an agent's MCP tools require authentication, the vault's ID goes in `vault_ids` at session creation. In the Python SDK, with `agent`, `environment` and `vault` already created:

```python
vault_session = client.beta.sessions.create(
    agent=agent.id,
    environment_id=environment.id,
    vault_ids=[vault.id],
)
```

The spelling matters for the port. PHP writes `vaultIDs`, Java writes `vaultIds`, C# writes `VaultIds` and Go writes `VaultIDs`. On Amazon Bedrock, most session samples need changes.